Before any financing decision, a cash forecast should be verified with a bookkeeper, since it does not replace accounting advice. That warning ends a short chat message which opens, in the sample, with the date range Apr 23 → Jul 21, 2026 and the data sources QuickBooks and PayPal. Between them sit the expected, low and high net at 30, 60 and 90 days, the flagged risks and the confidence band. This message is Step 6 in the worked example of the cash-flow-snapshot skill, from Anthropic's Small Business plugin.